"Try It Out: Knowledge" is a lesson in the Claude Academy course "AI Capabilities and Limitations". It is lesson 7 of 13 and takes 5 minutes. The previous lesson is "Knowledge", which shares the Knowledge section with it, and the next lesson is "Working Memory".